**Delivering Claude Code policy as a file on disk**

An administrator who wants to distribute Claude Code organization policy by copying a file to each machine must put it in the directory for that platform. Windows machines use `C:\Program Files\ClaudeCode\`, Linux machines and WSL use `/etc/claude-code/`, and Macs use `/Library/Application Support/ClaudeCode/`. In all three directories the file name is `managed-settings.json`, and the mechanism is known as file-based managed settings.